Automated provisioning systems can get a Zoom user who is active at once, with no activation email involved. The Zoom plugin for Claude (anthropics/knowledge-work-plugins) explains how in its user-and-meeting creation guide, which also notes that the user must be type 2 (Licensed) for this route. The action it recommends passing to `POST /users` for such a pre-activated account is `autoCreate`.